The manager of a bike repair shop sees two Xero entries in his list of connectors: one he set up himself, which works, and `small-business:xero`, which is unauthorized. He worries that Claude will make him export reports by hand. It should not. The month-end-prep skill in Anthropic's Small Business plugin takes its "Xero not connected or not authorised" fallback, which relies on exported reports, only when no Xero entry works at all.

An unauthorized `small-business:xero` sitting next to the owner's own live Xero connection counts as connected. The skill tells Claude to call the owner's entry instead and run the close through it. The plugin documents this case as "One connector, two registrations" in `shared/connector-neutrality.md`.